An unfamiliar string in `status`, a new name or a `null` in `product_surface`, or an extra field in the JSON should not break code that reads remote sessions from the Claude Enterprise Compliance API. Statuses and product surfaces are added over time, so unknown values are best carried along unchanged and unexpected fields skipped. Code written to behave this way is called a forward-compatible handler.